**Orion by Gravity: an AI analyst in the Claude marketplace**

Orion by Gravity is a plugin listed in the Claude marketplace at claude.com/marketplace/plugins/orion. Its listing carries an "Add to Claude" link and introduces the product in one line: "Get insights from your autonomous AI analyst."

The listing makes two claims about what this analyst does. The first concerns timing. Orion is described as working 24/7, analyzing trends, uncovering opportunities and "teeing up your next move before you even log in." On that description, the analysis goes on whether or not the user is signed in.

The second claim concerns data. The listing tells readers, "Your data is only telling half the story," and says that Orion connects a business's metrics with external data sources. It does not name those external sources.

Once added, the plugin offers tools, which are the named operations shown on its listing. Four of them deal with conversations:

- `ask_orion`
- `create_conversation`
- `list_conversations`
- `get_conversation_history`

Among all the plugin's tools, `ask_orion` is the only one that carries the product's own name, and `create_conversation` is the only one that begins with `create_`. The other two follow the `list_` and `get_` pattern that most of the plugin's tool names use. The listing gives these names without descriptions or parameters.